# Troubleshooting: An Internal MCP Server Has No Place in the Official MCP Registry

**Situation.** A team runs a Model Context Protocol (MCP) server at `mcp.acme-corp.internal` and ships a second one through a company package registry:

```bash
npx -y @acme/mcp --registry https://artifactory.acme-corp.internal/npm
```

The team wants both listed in the official MCP Registry, the centralized metadata repository for MCP servers that is currently in preview.

**Cause.** Both are private servers, meaning that only a narrow set of users can access them. The first sits on a private network and the second on a private package registry. The MCP Registry covers publicly accessible servers and does not support private ones.

**Fix.** Host your own private MCP registry and add the servers there. This is the recommended way to publish private servers.

**Making the private registry usable.** Besides its public REST API, the official MCP Registry defines an OpenAPI spec, a description of the API that other MCP registries can implement. Implementing it gives MCP host applications a standardized interface. Many downstream aggregators, such as MCP server marketplaces, are expected to implement this interface, and a private registry that does the same benefits from existing host application support. The spec is in the modelcontextprotocol/registry GitHub repository.

**A caution about reusing the official code.** Running a copy of the official registry may look like the shortest path, but its codebase is not designed for self-hosting, and the registry maintainers cannot provide support for that use case. A team that chooses to fork it has to maintain and operate the fork independently.